Claude for commerce, the open-source blueprint for a shopping agent and a merchant agent on Claude, ships three things. First, each agent has a working implementation on the Messages API, the Claude Agent SDK, and Claude Managed Agents. Second, there are runnable examples for retail, travel, telecom, and entertainment. Third, a Claude Code plugin scaffolds the same design against your own systems.